**Q: I already have my Anthropic key. That should be all I need for the Cookbook's LangChain RAG agent, since it's a Claude tutorial?**

One key won't cover it. The Python tutorial "Claude RAG agents with LangChain v1" in the Claude Cookbook (March 14, 2024) relies on three services, and each needs its own API key: Claude as the LLM, Voyage AI for embeddings, and Pinecone as the vector database used for retrieval.

The notebook keeps them in three variables near the top:

```python
# Insert your API keys here
ANTHROPIC_API_KEY = "<YOUR_ANTHROPIC_API_KEY>"
PINECONE_API_KEY = "<YOUR_PINECONE_API_KEY>"
VOYAGE_API_KEY = "<YOUR_VOYAGE_API_KEY>"
```

Replace each placeholder with your own key. With the Claude key in hand, you still have to obtain the Voyage AI and Pinecone keys.